Drafting daily risk commentary, investigating limit breaches, designing and testing new stress scenarios, and validating models and monitoring counterparties make up a list of four jobs for AI in an investment firm's risk function. Anthropic presents them as the main use cases for risk management in the middle office, in the chapter on that subject in its guide "The AI investment firm".